The Customer Support plugin for Claude can be used with or without connected tools. Its marketplace listing says that the richest experience comes from connecting a support platform, a CRM, a knowledge base and a project tracker. The listing also offers an alternative, which is to provide context manually and use the frameworks built into the plugin.